**How to look for a doctor with the Vital Care Finder plugin**

These steps follow a search for a US doctor with Vital Care Finder, a plugin in the Claude marketplace, from the first request to the phone call.

**Step 1. Say what care is needed.** Describe either the type of doctor or the medical issue. Someone who knows that they want a dermatologist can name the specialty, and someone with a sore knee can describe the knee problem instead.

**Step 2. Give a location.** Provide a ZIP code, or a city together with its state.

**Step 3. Add insurance if wanted.** Naming an insurance carrier or a plan filters the results. This step is optional.

**Step 4. Compare the nearby providers.** The plugin supports comparison by ratings, experience, areas of clinical focus, distance, location details, insurance match and relative cost indicators.

**Step 5. Look closer at a candidate.** Open the provider's profile, and view the locations on a map.

**Step 6. Call the practice.** Users can phone the practice directly. Vital Care Finder does not book appointments, so scheduling happens outside the plugin.

**Step 7. Confirm before relying on the result.** Insurance coverage is not guaranteed by the plugin, even when a plan was used as a filter in step 3. The plugin's listing tells users to check availability, network status and benefits with the provider and insurer.